**Calling Claude from Python with an Okta token**

A Python workload that can already obtain an Okta token, through a function `fetch_okta_token` returning a string, can use it to authenticate Messages calls to the Claude API. The client needs that function and four IDs, read below from environment variables. The object that bundles them for Workload Identity Federation is `WorkloadIdentityCredentials`, handed to `anthropic.Anthropic` through its `credentials` argument.

```python
import os
import anthropic
from anthropic import WorkloadIdentityCredentials

client = anthropic.Anthropic(
    credentials=WorkloadIdentityCredentials(
        identity_token_provider=fetch_okta_token,
        federation_rule_id=os.environ["ANTHROPIC_FEDERATION_RULE_ID"],
        organization_id=os.environ["ANTHROPIC_ORGANIZATION_ID"],
        service_account_id=os.environ["ANTHROPIC_SERVICE_ACCOUNT_ID"],
        workspace_id=os.environ.get("ANTHROPIC_WORKSPACE_ID"),
    ),
)

message = client.messages.create(
    model="claude-opus-5-6",
    max_tokens=1024,
    messages=[{"role": "user", "content": "Hello, Claude"}],
)
print(next(block.text for block in message.content if block.type == "text"))
```